Routing navigation and external links is one task, and processing callbacks is another, and the Zoom plugin for Claude assigns them to separate places in an iOS app that uses WKWebView. According to the lifecycle in the plugin's virtual-agent skill, the routing belongs in the WKNavigation delegate callbacks. Callback processing, listed one step earlier in the sequence, happens in `userContentController:didReceiveScriptMessage:`.